**Briefing: What Civic IQ Reads, What It Changes and How Answers Are Checked**

*Purpose.* Civic IQ is meant for companies that sell to US state and local government. Its Claude marketplace listing says it helps those companies find and win public-sector work from inside Claude. A user puts a question in plain language, and Civic IQ searches its own government data for the answer.

*What it reads.* Beyond solicitations and meeting signals, the data includes public contracts and purchase orders, government agencies near a location, and signals from the user's saved Civic IQ digest workspaces. Vendor spend data breaks down, line by line, which vendors agencies pay and for what. Vendor spend, contracts, nearby agencies and digest workspaces are all part of paid plans.

*What it changes.* Civic IQ changes one thing only: the user's own alerts, which are saved searches. Everything else it does is read-only.

*Its tools.* The listing names 14 tools. Grouped here by the words in their names, they are `create_alert`, `delete_alert` and `list_alerts`; `search_signals`, `get_signal` and `get_workspace_signals`; `find_vendors` and `search_vendor`; and `search_rfps`, `discover_contracts`, `find_nearby_agencies`, `get_contacts`, `list_digest_workspaces` and `account_details`.

*Checking answers.* The listing says that results link to the source document, and it gives this as the reason every answer can be checked.